Just after submitting his invoice-parsing app for approval, a developer spots a typo in its name and fears he must wait for the outcome. He can fix it immediately. For a Linked billing app in Claude Platform OAuth (beta) whose status is **Testing**, **In review** or **Not approved**, edits are saved directly. A live app with a change under review counts as well.

He corrects the name on the **Appearance** tab, which also holds the logo and homepage, and clicks **Save changes**. Redirect URIs are edited the same way on the **Settings** tab. A logo saves as soon as it is uploaded or removed. The Claude Console shows no confirmation dialog, and the status stays as it was. Because a review is under way, Anthropic now reviews the app as he edited it, in place of the version he submitted.